**How to ask Claude about recorded meetings with the tl;dv connector**

The tl;dv connector lets Claude read material that the tl;dv meeting recorder has already captured, namely transcripts, AI notes, summaries and highlights. Its reach includes your own calls as well as calls shared across your team and company. The requests below follow the suggestions in the connector's Claude marketplace listing.

*When you have one meeting in mind*

1. Name the meeting and ask for the transcript: "Get the transcript from yesterday's product sync."
2. Ask for a summary and the action items: "What were the action items from the Acme kickoff call?"
3. Request formal minutes if you need a written record: "Turn Monday's steering committee call into formatted minutes."
4. Go straight to the highlights: "What were the key moments in the Northwind demo?"
5. Have Claude write the follow-up email from the call: "Draft a follow-up to Northwind based on the demo call."

*When the answer is spread over several meetings*

1. Give a topic to locate each meeting where it came up: "Find every meeting where we discussed the pricing change."
2. After an absence, ask for notes on the calls you were not in: "Give me the notes from the three calls I missed while I was out."
3. Before an upcoming meeting, review earlier commitments: "What did we promise Acme on the last two calls?"

Each request concerns meetings that tl;dv has recorded, because the connector's read access covers what tl;dv has already captured.